The treasurer of a family foundation needs an estimate of how money will flow between the foundation and the private funds it already holds. He is asking about the current portfolio, not about new commitments.

In the Chronograph LP plugin for Claude, `chronograph-cashflow-forecast` addresses that question. It forecasts private capital cashflows at the level of the LP, meaning the limited partner or investor, for existing portfolios. Two inputs shape the forecast: portfolio data drawn through the Chronograph MCP connection, and a Takahashi-Alexander style model for projecting the cashflows.

Because the foundation is the investor and its funds are already in place, this component matches his case. Had he wanted to plan future commitments instead, the same plugin offers a separate component, `chronograph-commitment-pacing-planner`.